**We're on the third-party version of Claude Desktop, and I heard the design and slide-making features are still in beta there. Is that so?**

That isn't so. Design and Slides became generally available in Claude Desktop on third-party (3P). The two features are for making designs and slide decks with Claude. Both reached general availability in the 3P version of Claude Desktop, according to Claude's changelog, so neither Design nor Slides is described as a beta there.